**Q: A colleague says starting on Claude Haiku 5.5 is just for throwaway demos. When does it really make sense?**

Prototypes are one good fit, but the list is longer. Starting with Claude Haiku 5.5 and upgrading only for specific capability gaps is called the efficiency-first approach. It allows quick iteration, lowers development costs, and is often sufficient for many common applications. It works best in four situations:

- Initial prototyping and development
- Applications with tight latency requirements
- Cost-sensitive implementations
- High-volume, straightforward tasks

An application that handles a large number of simple requests, or one that must answer quickly, therefore has good reason to begin on Claude Haiku 5.5.